**List Telemetry Destinations on Claude Platform on AWS**

List Telemetry Destinations, a beta organization endpoint, is reached on Claude Platform on AWS at the regional host `aws-external-anthropic.$AWS_REGION.api.aws`. The curl request is signed with SigV4 through `--aws-sigv4`, supplies the access key pair with `--user`, and adds the `x-amz-security-token` header for the session token. It also carries an `anthropic-workspace-id` header.

```bash
curl https://aws-external-anthropic.$AWS_REGION.api.aws/v1/organizations/telemetry_destinations \
    -H 'anthropic-version: 2026-10-21' \
    --aws-sigv4 "aws:amz:$AWS_REGION:aws-external-anthropic" \
    --user "$AWS_ACCESS_KEY_ID:$AWS_SECRET_ACCESS_KEY" \
    -H "x-amz-security-token: $AWS_SESSION_TOKEN" \
    -H "anthropic-workspace-id: $ANTHROPIC_AWS_WORKSPACE_ID"
```